Ask Claude Code about trust and safety for a shopping agent, or about treating UI as tools, and matching material can load into the conversation if the Claude for commerce plugin is installed. The same happens for merchant operations, evals, prompt caching, and the architecture. What loads is one of the six skills that the plugin carries on top of its four commands, and the trigger is a conversation that matches the skill. Claude for commerce is an open-source blueprint for commerce agents on Claude.